`isComplete()` is a method on `MessageAccumulator`, the Claude PHP SDK class that builds a final message from streamed events. It shows whether the stream ended early: a false result after the event loop means the message is unfinished. The check belongs between the loop over a `createStream()` result and the call to `message()`.

```php
foreach ($stream as $event) {
    $accumulator->accumulate($event);
}
if (!$accumulator->isComplete()) {
    throw new RuntimeException('The stream ended early');
}
$message = $accumulator->message();
```